**Q: I've searched the Anthropic Python SDK for a method to link an Amazon Bedrock project to an Enterprise Frontier Safeguards user profile. Am I missing it?**

You aren't: the SDK has no method for that endpoint. Send a custom request with `client.post`, using an Organization Admin's credential and passing the beta header through `options`:

```python
client = anthropic.Anthropic()

profile_id = "uprof_011CZkZCu8hGbp5mYRQgUmz9"

link = client.post(
    f"/v1/user_profiles/{profile_id}/providers/aws/bedrock_workspaces",
    cast_to=object,
    body={
        "workspace_arn": "arn:aws:bedrock:us-east-1:123456789012:project/proj_abc123def456",
        "application_token": os.environ["APPLICATION_TOKEN"],
    },
    options={
        "headers": {"anthropic-beta": "user-profiles-bedrock-workspaces-2026-10-21"},
    },
)

print(link)
```

Substitute your end customer's profile ID and their project's ARN, unchanged from what AWS returned. `APPLICATION_TOKEN` holds the project's application token, which is good for about an hour. Success returns an ID beginning with `bewo_`.